**Q: I wrote a Go helper that accepts `*pagination.PageCursor[T]`. It works for listing environments, but the compiler rejects it for Managed Agents sessions. Aren't all the list results the same type?**

They aren't. In the beta namespace of the Anthropic Go SDK, `client.Beta.Sessions.List` sends GET /v1/sessions and returns `*pagination.BidirectionalPageCursor[anthropic.BetaManagedAgentsSession]`, which is a different pagination type.

```go
// params is an anthropic.BetaSessionListParams
page, err := client.Beta.Sessions.List(ctx, params)
// page is *pagination.BidirectionalPageCursor[anthropic.BetaManagedAgentsSession]
```

The list methods for environments, environment work, agent versions and session events return `pagination.PageCursor`, so your helper's parameter type matches those. The sessions list needs code written for `pagination.BidirectionalPageCursor`.